Refactoring existing prompts and skills is one of the scaffolding changes recommended for Claude Fable 5. A skill here is a set of reusable instructions for an agent, and those developed for prior models are often more prescriptive than Claude Fable 5 needs. The excess can degrade output quality. The refactor consists of reviewing what has accumulated and considering the removal of older instructions wherever the model's default performance turns out better.